# Runbook: adding an MCP server to an agent in a `limited` cloud environment

Use this procedure when an agent on Claude Managed Agents (beta) needs an MCP server and its cloud environment restricts traffic with `limited` networking. On Amazon Bedrock some security settings are unavailable or have other defaults, so check the differences first.

**Know the three settings.** A `limited` environment offers `allowed_hosts`, `allow_package_managers` and `allow_mcp_servers`. The first opens each listed host to sandbox code for any request, with Go's module services as the exception.

**Step 1: vet the host.** It should be one you operate or trust. Stay away from `*.` wildcards and from shared-hosting domains where anyone can publish.

**Step 2: list it, and leave `allow_mcp_servers` at its default of off.** In Python, with `client` as the SDK client:

```python
environment = client.beta.environments.create(
    name="inventory-agent",
    config={
        "type": "cloud",
        "networking": {
            "type": "limited",
            "allowed_hosts": ["mcp.example.com"],
            "allow_mcp_servers": False,
        },
    },
)
```

The flag itself gives sandbox code no host, since Managed Agents makes MCP connections from Anthropic's servers. The list entry does have a side effect: code in the sandbox can now reach `mcp.example.com` as well. Other SDKs spell the flag `allowMcpServers` (Java), `allowMCPServers` (PHP), `AllowMcpServers` (C#) and `AllowMCPServers` (Go).

**Step 3: create a session.** While the flag is off, session creation checks every MCP server's host against the list and rejects the request when one is missing. A session update that changes `mcp_servers` goes through the same check, so a server added later needs its host listed too.

**Step 4: treat the web tools separately.** Neither `allow_mcp_servers` nor `allow_package_managers` adds a host for web search or web fetch.